Owen leads a data engineering team whose members have added several extensions to Claude Code on their laptops. He wants the team's automated jobs to have the same extensions installed when they run.

The Claude Code Base Action (`anthropics/claude-code-base-action@beta`), which runs Claude Code in GitHub Actions workflows, has two inputs for this. The `plugins` input takes the names of the Claude Code plugins to install. The `plugin_marketplaces` input takes the Git URLs of plugin marketplaces to install.

Both lists are newline-separated, so Owen puts each plugin name on its own line under `plugins` and each marketplace Git URL on its own line under `plugin_marketplaces`, inside the step's `with` block. Neither input is required, and each defaults to an empty string.